Say your proxy's `routes` map forwards the subdomain `wiki` to an internal MCP server, and that server expects requests on the path `mcp`. To point a Claude Managed Agents agent at it through an MCP tunnel, a research preview feature of Claude Platform, type `wiki` into **Subdomain** and `mcp` into **Path** on the server's card in the Claude Console. Then verify that both appear with the tunnel domain, as in `https://wiki.abcd1234.tunnel.anthropic.com/mcp`, on the **Resolves to** line.